An observability engineer named Tomasz collects OpenTelemetry (OTEL) traces from his team's Claude Code usage. Looking at a trace, he cannot tell which agent made a given tool call, and the work of subagents running in the background does not sit beneath the call that launched it.

Both problems were addressed in Claude Code 2.1.145, released May 19, 2026. Spans named `claude_code.tool` gained two attributes, `agent_id` and `parent_agent_id`. The release also fixed trace parenting: spans from a background subagent now nested under the Agent tool span that dispatched that subagent.

Tomasz should have the team check `claude --version` and update any installation older than 2.1.145. He can then filter or group `claude_code.tool` spans by `agent_id` and `parent_agent_id`, and follow a background subagent's activity by expanding the Agent tool span that started it.